**Which client and methods do I need for a long-running custom tool loop in Claude Managed Agents with TypeScript?**

Anthropic's reference custom tool loop for Managed Agents (beta) builds one sessions client with a retry count of 10 and uses it for everything:

```typescript
const sessions = client.withOptions({ maxRetries: 10 }).beta.sessions;
```

Four methods on it do the work, and each takes the session ID. `sessions.events.send` posts approvals and tool results, `sessions.events.stream` opens the live event feed, `sessions.events.list` reads the event history, and `sessions.retrieve` fetches the session so that you can check its status. Here `client` is a `new Anthropic()` instance from `@anthropic-ai/sdk`. The full loop needs version 1.19.0 or later, the first with permission policies on custom tools.